A consulting firm's analyst notices that the chat line and the Cowork line on her spending dashboard both dropped, yet the overall Claude total held steady.

Her dashboard is probably missing a third value. In the Claude API's beta Get Cost By Dimension endpoint (`GET /v1/organizations/analytics/cost`, header `anthropic-beta: analytics-usage-cost-2026-08-24`), grouping by product can return `chat_cowork_unified`. This is Chat and Cowork unified, meaning Cowork's features inside claude.ai chat. When a member has it turned on, that member's chat and Cowork usage is reported under `chat_cowork_unified` instead of `chat` or `cowork`.

To track chat and Cowork spend together, she adds the `group.product` rows for `chat`, `cowork`, and `chat_cowork_unified`. If she wants to filter on the unified value, there is one condition: it is accepted as a filter only where Chat and Cowork unified is available.